**Found one bug, suspect there are more like it. Does Claude for Security Leaders, Level 2 cover finding the rest?**

It does, in an exercise on hunting variants, meaning other places where the same flaw lives. In Anthropic's "Claude for Security Leaders, Level 2" workshop, attendees first turn a finding into a Semgrep rule. They then see Claude search the whole practice app for every other place that flaw appears and rank what it finds. Anthropic says attendees leave with a sample Semgrep rule to adapt for their own code and a ranked list of the flaw's locations in the practice app.